`Ctrl+X` pressed twice in Claude Code's agent view and the `claude rm` shell command both delete a background session, but they treat uncommitted work differently. Agent view, the research-preview screen opened with `claude agents`, removes the git worktree Claude created for the session, uncommitted changes included. That worktree is the isolated checkout where the session edits files, so commit anything you want before pressing the shortcut. When the worktree holds uncommitted changes, `claude rm` leaves both the worktree and the session's row in place.